# Decision guide: when to verify the math that Claude does

Claude, Anthropic's AI model, can process mathematical equations and perform calculations. Anthropic pairs that ability with a caution: a calculation that is complex or mission-critical should be verified, either with specialized mathematical software or by manual methods. Two questions sort out whether a given piece of work falls under that caution.

**Is the calculation complex?** If so, verify the result that Claude gives. Complexity is enough of a reason by itself, even when little depends on the answer.

**Is the calculation mission-critical?** Mission-critical means that the success of a task or project depends on the figure being right. If that describes the situation, verify the result. The condition is "complex or mission-critical," so a short and simple computation still needs checking when the outcome rests on it.

| Complex? | Mission-critical? | What Anthropic advises |
|---|---|---|
| Yes | Yes | Verify Claude's result. |
| Yes | No | Verify Claude's result. |
| No | Yes | Verify Claude's result. |
| No | No | Neither condition for verification applies. |

**Which kind of check counts?** Two routes are recommended. One is specialized mathematical software, meaning a program built for mathematical work. The other is a manual method, such as working the problem through by hand. Either route is acceptable, and both take place outside Claude. Asking Claude to repeat the calculation is not one of the two recommended forms of verification.

A person who wonders whether Claude can take on an equation at all has a direct answer: it can handle equations and it can calculate. The remaining decision is whether the result is complex enough, or important enough, to confirm with math software or by hand before relying on it.